**Enterprise plan, `claude mcp add --web` stopped with `Claude Code couldn't check this address`. Fix?**

On Team and Enterprise plans (Claude Code v2.1.332 or later), the command stops on that message, and also for any address that is neither one of your organization's connectors nor a verified listing. The remedy is identical in both situations.

First look for the connector at claude.ai/customize/connectors. If you find it, connect it, then run `/reload-plugins` in an open Claude Code session or begin a new one.

If it's missing, ask an Owner to add it on claude.ai under **Organization settings > Connectors** (claude.ai/admin-settings/connectors), or add it there yourself if you can. Once that's done, run `claude mcp add --web` again.